`org_office_agents_otlp_settings_updated` is an activity type in the Claude Compliance API feed (`GET /v1/compliance/activities`). It records that the organization's Office agents OpenTelemetry monitoring export settings were updated. The object includes an optional `new_otlp_protocol` field, which is a string or null. The export endpoint itself is never included in the record, so the activity cannot be used to look up the endpoint value.